**TLS problems on Monday, a slow classifier on Tuesday**

*Both days we got no verdicts through. I'd have guessed Inference hooks treat those as the same "no answer" failure. Do they?*

They are separate error types with different consequences. A failed TLS handshake is a `DlpWebhookTransportError`: the connection failed or dropped before a complete answer arrived. A refused or reset connection, a hostname that doesn't resolve, and a hostname that resolves to a private address belong here too. None of them counts toward the circuit breaker.

The slow day is `DlpWebhookTimeoutError`, meaning your AI security server returned no verdict within the timeout you set. Timeouts do count toward the breaker, which stops Claude Enterprise Inference hooks enforcement after sustained server failures. In shadow mode, where denies block nothing, timeouts don't count either.